A developer's agent behaves oddly inside its container, and she wants to know which tools are installed there and whether she can open a shell to look around.

In the Cloudflare Containers demo from anthropics/claude-quickstarts, `container/Dockerfile` builds on `debian:12-slim`. It adds the `ant` CLI, pinned by `ARG ANT_VERSION`, along with `rg`, `git`, `curl` and `jq`, and it runs as a non-root user named `sandbox`.

Shell access comes from a setting in `wrangler.toml`:

```toml
ssh = { enabled = true }
```

With it on, `wrangler containers ssh` connects her to a runner, one of the containers serving a session, while she debugs. The demo's README says to turn this setting off for anything real.